**`client.beta.sessions.events.stream`**

`client.beta.sessions.events.stream(session_id)` yields the events of a Claude Managed Agents session as they arrive, and Python code branches on `ev.type`. Text blocks come in `agent.message`, and tool names are in `ev.name` on `agent.tool_use` and `agent.mcp_tool_use`. The loop returns on `session.status_idle`. It raises an error on `session.status_terminated`, since the session ended before going idle.

```python
def wait_for_idle(session_id: str) -> None:
    for ev in client.beta.sessions.events.stream(session_id):
        t = ev.type
        if t == "agent.message":
            for block in ev.content:
                if block.type == "text":
                    print(block.text)
        elif t in ("agent.tool_use", "agent.mcp_tool_use"):
            print(f" [{ev.name}]")
        elif t == "session.status_idle":
            return
        elif t == "session.status_terminated":
            raise RuntimeError("Session terminated before going idle.")
```